`served_version_pinned` is `true` on a pinned plugin in the Plugins API for Claude Enterprise organizations, and that pinned state governs uploads sent to `POST /v1/organizations/plugins/{plugin_id}/versions`. With a pin in place, an uploaded version is stored and left unserved until someone chooses it as the served version, meaning the one members receive. Without a pin, the upload normally becomes the served version as soon as it is stored. The unpinned case carries a risk: if content scanning is on, members can lose the plugin.